The `data` array in the example 200 response of the Claude API's List Skill Versions endpoint (`GET /v1/skills/{skill_id}/versions`) contains items with six fields: `id`, `created_at`, `description`, `name`, `skill_id` and `type`. In that example, `type` has the value `"skill_version"`, `created_at` is a timestamp string, and `skill_id` identifies the skill.

```json
{
  "data": [
    {
      "id": "id",
      "created_at": "2024-10-30T23:58:27.427722Z",
      "description": "description",
      "name": "name",
      "skill_id": "skill_01JAbcdefghijklmnopqrstuvw",
      "type": "skill_version"
    }
  ],
  "next_page": "next_page"
}
```